**When the head count changes after the list is written**

Nadia had a recipe and shopping list ready in Apple Notes, written by Claude for a party of 15. Then the organizer texted that more people are coming, and she is facing a session with a calculator, redoing every quantity in two places.

Claude can update a note that it saved to Apple Notes when details change. This works through the "Read and Write Apple Notes" extension of Claude for Desktop on a Mac, the same extension that created the note.

Nadia returns to the conversation, explains what changed and states the adjustment she wants: "Sarah just texted that it's 25 people now. Update my Notes with 1.5x quantities for both the recipe and shopping list." Claude rescales the amounts in the recipe and in the list, so that what she buys matches what she bakes.